**Q: I run Claude Code on self-hosted runners and counted on auto mode flatly refusing remote `rm -rf` commands. Does it still?**

Not all of them. Claude Code 2.1.359 (January 5, 2027) changed auto mode to decide more deletes that it used to refuse, such as:

```
ssh host "cd dir; rm -rf $DIR/*"
```

To keep refusing these on self-hosted runners, add a deny rule for any one Bash command to the managed settings in effect there. The rule doesn't have to name a delete. This one works:

```
Bash(shutdown:*)
```

Placement matters. If your sessions receive server-managed settings, put the rule there. Otherwise, add it to the runner's `managed-settings.json`.